A ski resort's planning assistant runs a slow snowmaking simulation, and the developer is writing the branch that detects when Claude wants to pause. She looks for a dedicated stop reason and plans to show Claude's preceding sentence as a status line.

With async tools on the Claude API, on a model that supports them, Claude calls the wait tool like any tool that the application runs. The response's `stop_reason` is `tool_use`, and it has a block like this:

```json
{ "type": "tool_use", "id": "toolu_02", "name": "wait", "input": { "timeout_seconds": 120 } }
```

The branch should match on the name `wait`. `timeout_seconds` is optional and limits this one wait. The API doesn't act on it, so the timer is the application's job. The status line shouldn't depend on Claude's sentence, because text before a `wait` call doesn't always reach the application as a `text` block.